**Searching for royalty-free samples inside Claude**

Looking for royalty-free samples does not require switching out of Claude: a user can run the search from within it. The catalog being searched belongs to Splice, and the link that makes the search possible is the Splice connector. It appears in Anthropic's Claude changelog among the new connectors that join Claude to the creative software people already use to make things.